**Organizing project context into four parts**

Setup details, working rules, design facts and present priorities can each get their own place in a project's instruction file. Anthropic's guide "Scaling agentic coding across your organization" demonstrates this split in its appendix with a project-level CLAUDE.md for a sample cloud task scheduler. Setup goes under `## Development Environment`, rules under `## Claude Code Guidelines`, design facts under `## Architecture Notes`, and the team's ongoing work under `## Current Sprint Focus`.